**Collecting deliverables outside the working directory**

Imagine an SDK worker for self-hosted Claude Managed Agents (beta) whose working directory is `/workspace`, and you want final deliverables saved in a folder elsewhere on the host. Give the folder's full path in the agent's system prompt, and make it reachable for the file tools (`read`, `write`, `edit`, `glob`, `grep`). The setting governs only those five tools: it is no sandbox and has no effect on `bash`. To grant the access, add the folder to `allowed_roots` (TypeScript: `allowedRoots`; Go: `AllowedRoots`) on `AgentToolContext`, the execution context for tool calls.